**`linked_organization_spend_limit_reached` after a credit purchase**

Seeing `402 linked_organization_spend_limit_reached` again soon after a customer buys credits is possible in Claude Platform OAuth linked billing (beta), where the customer's organization pays for your app's Claude API requests. A purchase can take some time to apply, so try the request again later. An organization that had no billing set up before the purchase may keep getting `403 user_profile_not_billable` for the same reason. Separately, some credits can't pay for these requests, so a balance above $0 USD can still produce the `402`.